A restaurant chain's menu-description writer has an Azure identity and a Kubernetes service account, but nothing yet tells Microsoft that the second may act as the first. On Azure Kubernetes Service (AKS), that link is the federated credential, a required piece of Entra Workload Identity when pods reach the Claude API through Workload Identity Federation (WIF). It lives on the user-assigned managed identity and trusts the cluster's OIDC issuer for one specific service account.

```bash
AKS_OIDC_ISSUER=$(az aks show \
  --resource-group <RESOURCE_GROUP> \
  --name <CLUSTER_NAME> \
  --query oidcIssuerProfile.issuerUrl -o tsv)

az identity federated-credential create \
  --resource-group <RESOURCE_GROUP> \
  --identity-name claude-inference-identity \
  --name claude-inference-aks \
  --issuer "$AKS_OIDC_ISSUER" \
  --subject system:serviceaccount:inference:claude-inference \
  --audience api://AzureADTokenExchange
```

Here `--subject` points to the service account `claude-inference` in the namespace `inference`. The `--audience` value is fixed by Microsoft Entra and has no connection to the Claude API audience app registration.